**Would a blanket find-and-replace fix the names in my commands?**

*We first installed self-hosted Claude Managed Agents before 0.16 and have `earlierNames: true`. My plan is to replace every `cma-server` with `cma-onprem` in the Kubernetes commands I copy. Safe?*

A blanket replacement breaks things, because the setting doesn't affect the `cma-server` namespace or the `cma-server-image` image. Both must stay as written.

The substitution is correct for these objects:

* The server's Deployment and Service are `cma-onprem`, documented as `cma-server`.
* The migration Job is `cma-onprem-migrate`, documented as `cma-server-migrate`.
* Each environment's Job is `cma-onprem-environment-<name>`, documented as `cma-server-environment-<name>`.

Secrets have earlier names too, and one doesn't follow the pattern: `cma-server-keys` is `cma-onprem-server` on your cluster. These names apply to installs first made at 0.15.0 or earlier, with `earlierNames: true` in the server values file.